**OpenTelemetry trace context propagation (Claude Agent SDK for TypeScript)**

OpenTelemetry trace context propagation was added in version 0.2.113 of the Claude Agent SDK for TypeScript. With it, the SDK forwards the calling application's active trace context to the CLI subprocess that it spawns. As a result, spans are parented under the caller's distributed trace, which is the trace that was active when the application made its call.